# What the Banker Gathers Compared with What the Buyer Reads

The `teaser` skill in the Investment Banking plugin (Anthropic's anthropics/financial-services repository) collects information about a company and turns it into an anonymous one-page summary for a sell-side M&A process. What it gathers differs from what it prints.

| Gathered as input | Shown on the teaser |
|---|---|
| Key selling points, 3-5 highlights | Investment highlights, 4-6 bullets |
| Revenue, EBITDA, growth rate, margins | Revenue, revenue growth as CAGR, EBITDA, EBITDA margin, employees |
| Geographic footprint | Regions such as "Southeast US" or "Midwest", with no specific city |

EBITDA is earnings before interest, taxes, depreciation and amortization, and CAGR is compound annual growth rate. The remaining inputs are the company description (what it does, how it makes money), the sector, what to anonymize versus disclose, and whether the target buyers are strategic, financial, or both.

The highlight bullets draw on six topics: market leadership or positioning, revenue quality (recurring percentage, retention, diversification), growth trajectory, margin profile and expansion opportunity, management strength, and strategic value or synergy potential. Words like "leading", "differentiated" and "high-growth" are acceptable there if true.

Numbers face limits of their own. The skill wants enough financial detail to qualify serious buyers, though not so much that tire-kickers waste time. Revenue becomes a range if the sector is small, and headcount is omitted if too distinctive. Company, brand, product, customer and partner names are barred, as are logos, screenshots and identifiable imagery.

The page ends with a transaction overview of two or three sentences: the offer (100% sale, majority stake or growth equity), an indicative timeline, and a contact for expressions of interest.